**`ANTHROPIC_GOOGLE_CLOUD_*` settings select the platform in `ant`**

`ANTHROPIC_GOOGLE_CLOUD_PROJECT`, `ANTHROPIC_GOOGLE_CLOUD_WORKSPACE_ID` and `ANTHROPIC_GOOGLE_CLOUD_LOCATION` each make the `ant` CLI (1.43.0 or later) use Claude Models on Google Cloud (Anthropic managed) once set. Giving the project, workspace ID or location as a flag, for instance `--google-cloud-project`, has the same effect. The generic `GOOGLE_CLOUD_PROJECT` variable doesn't trigger the switch on its own. To check the result, look for `Google Cloud` as the active credential in the output of:

```bash
ant auth status
```